**Enterpret in the Claude Marketplace: One Graph for Customer Feedback**

Voice of customer data is the record of what customers say about a product and about the company that makes it. Enterpret, a listing in the Claude marketplace, connects the Enterpret service to Claude so that this data and other customer feedback can be analyzed in Claude. Its tagline states the purpose in one line: "Get answers from unified feedback of your customers."

The word "unified" refers to the Enterpret customer context graph, where a user's feedback from different channels is brought together. Once Enterpret is connected, a person can ask Claude what customers are saying across these kinds of material:

- support tickets
- sales call transcripts
- app reviews
- NPS (Net Promoter Score) and CSAT (customer satisfaction) surveys
- Slack

Behind those categories sit specific systems. According to its marketplace listing, Enterpret gathers feedback from 50+ sources. The listing gives eight by name as examples: Zendesk, Intercom, Salesforce, Gong, the App Store, Google Play, G2 and Qualtrics. It follows them with "and more," so the eight are a sample of the 50+ and not the full set.

The two lists describe the feedback from different angles. One names the types of feedback a question can range over, such as tickets, transcripts, reviews and surveys. The other names products and stores from which Enterpret says it collects feedback. A question put to Claude through Enterpret concerns the feedback unified in the user's own customer context graph.